**Design note: who writes what in Claude Code's `~/.claude` directory**

The `~/.claude` directory mixes files with several different authors. Knowing the author of each part tells you how it changes.

*Written by you, or by a command you run.* Custom color themes are an example. Each `.json` file in `~/.claude/themes/` starts from a built-in preset named in `base` and changes color tokens through an `overrides` map. You can write that JSON yourself or have `/theme` create it in a session. Choosing the theme records `custom:<slug>` as your theme preference.

*Written by Claude.* `~/.claude/projects/` contains auto memory, the notes Claude carries between sessions about your role, your preferences, your corrections, project decisions, and places to find outside information. The repository path keys each project's memory directory. Claude picks the filename for every memory, saves it as a separate topic file such as `user_role.md`, and adds it to the `MEMORY.md` index. It opens a topic file only when a related task arises.

*Managed by `claude plugin` commands.* `~/.claude/plugins` stores cloned marketplaces, the installed versions of plugins, per-plugin data, and `installed_plugins.json`, the record of what is installed. Plugins synced from a claude.ai account download into `~/.claude/plugins/synced/`.

*Written by Claude Code as you work.* Ordinary use produces transcripts, prompt history, file snapshots, caches, and logs, and these application data files also accumulate in `~/.claude`.